Counting tokens for a Claude API request that includes tools calls for a different C# type than sending that request does. The compiler points out the conflict in the cases where it has an effect. The cause is that token counting declares `MessageCountTokensParams.Tools` with the `MessageCountTokensTool` union, whereas message creation declares `MessageCreateParams.Tools` with the union named `ToolUnion`.